Deciding when to stop scanning a codebase for the first time depends on how many net-new vulnerabilities each run still turns up and on how much risk is acceptable for that system; a single pass is not the recommendation, and several runs are. Once that initial round is over, scans resume on a periodic schedule or after meaningful code changes. Anthropic gave this schedule for its find-and-fix loop in "Using LLMs to secure source code", dated May 27, 2026.